**Q: What exactly counts as one "memory"? A row, an embedding, a chat message?**

It's a text file. Inside a Claude Managed Agents memory store (public beta), each memory is a single text file addressed by its `path`, such as `/formatting_standards.md`. It has an ID with the `mem_` prefix and is scoped to the store that contains it. One memory can be at most 100KB, and the preferred layout is many small files over a few large ones. For a support agent, that could mean one file for tone preferences, another for product naming rules, and a third for open project notes, each under its own `path`.